Nadia's catering company runs a menu-costing assistant that was pointed at the events team's connection for a week. It is fixed now. She has printed an identifier for each deployment's signing authority and needs to know what a match means.

Those identifiers are certificate authority (CA) fingerprints, and for a Claude Enterprise MCP tunnel they give two outcomes. If another install on the wrong tunnel (the events team's) prints the same fingerprint as her corrected install, the CA is kept on that tunnel, since revoking it would make that install's requests fail immediately. If no install there matches, stopped ones included, an Owner opens the wrong tunnel's page and revokes the CA that has her install's fingerprint. She never revokes it on the correct tunnel. On a research preview tunnel, the procedure requires release 3.0.0 or later.